**Keeping each piece of advice short**

*I'm new to this. The bigger model that guides my executor can be wordy. Can I put a ceiling on each consultation, and how would my code tell that the ceiling was reached?*

Set the optional `max_tokens` field on the definition of the Claude API advisor tool (beta):

```json
{"type": "advisor_20260301", "name": "advisor", "model": "claude-opus-5-5", "max_tokens": 2048}
```

The bound applies per call and covers the advisor's total output, meaning thinking and text together. Choose the number with both in mind. When a call reaches the cap, two things happen. The advisor result block carries `stop_reason: "max_tokens"`, which your code can check. A truncation note is also appended to the advice that the executor (the request's top-level `model`) sees, so the cut is visible to it.